An empty table greets the manager of a hotel group's spa division whenever she opens her Claude spend view. Staff use Claude daily, and their projects carry the cost code `Spa`. The developer's query asks for `spa`.

Case is the first suspect when a project tag filter returns no rows. In the Usage and Cost Analytics API's reports by project and project tag (beta, header `analytics-usage-cost-2026-08-24`), tag values are case-sensitive, so `spa` doesn't match `Spa`. The filter has to use the value's exact case.

The second suspect is the tag key, meaning the name of the tag that holds the value. A value on a tag key that the organization hasn't created matches nothing, so a misspelled key also empties the table. The tags page in claude.ai, at https://claude.ai/admin-settings/tags, shows each tag's name to check against.